# `CLAUDE_GATEWAY_LOG_FORMAT=json`

`CLAUDE_GATEWAY_LOG_FORMAT=json` changes the format of the Claude apps gateway's operational log lines. With it, each line becomes JSON carrying `severity`, `time` and `message`. Claude Code 2.1.319 added the option on November 6, 2026, for log collectors that read the log level from a field.

```
CLAUDE_GATEWAY_LOG_FORMAT=json
```